A person can use Claude without installing anything on a desktop computer, because Claude is offered on the web and on iOS and Android mobile devices. For that reason Anthropic, on its Claude product overview page, says that using Claude does not require the Claude desktop app, which is one option alongside web and mobile.